An in-house lawyer at a manufacturer has disputes pending in both federal court and several state courts. He wants one source for both kinds of record instead of a separate lookup for each court system. The Bloomberg Law plugin for Claude speaks to this need: it gives access to a collection that holds federal court dockets and state court dockets alike.

The phrase "market-leading," applied to that collection, comes from the plugin's own listing in the Claude marketplace and is the listing's claim. Access works by connecting Claude to Bloomberg Law MCP, which he does with the "Add to Claude" link on the Bloomberg Law listing. From there he can search the dockets and retrieve docket details and filing information.